**Q: Privacy.com plugin for Claude: what tools does it come with?**

The Privacy.com plugin, listed in the Claude marketplace for managing virtual cards and tracking spending patterns, provides ten tools:

- get_card
- get_pan
- list_cards
- list_transactions
- close_card
- create_card
- pause_card
- unpause_card
- update_card_memo
- update_card_spend_limit

Judging by their names, four of them retrieve information (get_card, get_pan, list_cards and list_transactions). The other six act on cards: creating, closing, pausing or unpausing a card, and updating a card's memo or its spend limit.